**Handoff checklist: extending a Python Claude Tag prototype to other SDK languages**

A prototype in the Python SDK reads one Slack channel and one workspace through the Claude Tag API:

```python
import anthropic

client = anthropic.Anthropic()
tag = client.beta.organization.claude_tag

channel = tag.slack_channels.retrieve("slch_011CZkZmRt4vNq8sHbYw2KdX")
workspace = tag.slack_workspaces.retrieve("slws_011CZkZnWa7xPc3uJfZe5LgT")

print(channel.settings.enabled, workspace.settings.instructions)
```

The `slch_` and `slws_` values are Claude Tag's own channel and workspace IDs. The receiving teams will add lookups and a feed of Claude Tag Bundle attachments. Confirm each item with them.

1. **Access.** The organization is on Claude Enterprise, the only kind that can use this beta, whose header is `experimental-claude-tag-2026-10-21`. The prototype expects the Enterprise Admin API key in `ANTHROPIC_API_KEY`.

2. **Names.** Each team has the spelling for its SDK. The first two names filter lists by Slack's IDs, the third is an option on Get Slack Channel, and the fourth is the last-change time.

| API name | Java | PHP | C# and Go |
| --- | --- | --- | --- |
| `slack_workspace_id` | `slackWorkspaceId` | `slackWorkspaceID` | `SlackWorkspaceID` |
| `slack_channel_id` | `slackChannelId` | `slackChannelID` | `SlackChannelID` |
| `include_inherited` | `includeInherited` | `includeInherited` | `IncludeInherited` |
| `updated_at` | `updatedAt` | `updatedAt` | `UpdatedAt` |

3. **Java versus PHP.** The two agree on the last two rows and differ on the first two, where Java ends in `Id` and PHP ends in `ID`. Names copied between them need a second look.

4. **Bundle feed.** The design doesn't poll the channel timestamp for attachments, whether the code calls it `updatedAt` or `UpdatedAt`. A Bundle can be attached or detached without that act moving the value. The feed checks where the Bundle is attached instead.